# Worked Example: A Production Approval Command for Claude Code

The plugin-dev plugin's Command Frontmatter Reference includes a "Manual-Only Command", a Claude Code slash command that only a person can start:

```markdown
---
description: Approve production deployment
argument-hint: [deployment-id]
disable-model-invocation: true
allowed-tools: Bash(gh:*)
---

<!--
MANUAL APPROVAL REQUIRED
This command requires human judgment and cannot be automated.
-->

Review deployment $1 for production approval:

Deployment details: !`gh api /deployments/$1`

Verify:
- All tests passed
- Security scan clean
- Stakeholder approval
- Rollback plan ready

Type "APPROVED" to confirm deployment.
```

**The restricting line.** `disable-model-invocation` is an optional Boolean frontmatter field, false unless set. Its purpose is to stop the SlashCommand tool, Claude's means of invoking commands programmatically, from running the command. Because it is true here, the tool has no access, and the command starts only when a user types it as `/command`. The reference regards that as safer for sensitive operations.

**The comment.** Authors who set the field are advised to document why in the command's comments, and the HTML comment does so by stating that human judgment is required.

**The argument.** `argument-hint: [deployment-id]` documents the single expected argument, which the body calls `$1`. It appears in the prose and inside the inline bash execution that fetches the deployment details.

**The tools.** `allowed-tools: Bash(gh:*)` filters Bash to `gh` commands.

**The confirmation.** The last line asks the user to type "APPROVED".

Two cautions accompany the field in the reference. It limits Claude's autonomy and should therefore be used sparingly, and an author should consider whether an always-manual command ought to exist.